Does gating the pay tool behind human sign-off make a Claude agent's setup complete? Not when that is the only payment tool and the system prompt tells Claude never to initiate a payment, because the approver learns of a request through the very call Claude is told to avoid. Give Claude a second tool for requesting or queuing payments, or else drop the `Never initiate` and `Prepare the payment request` sentences and require a person's approval on every payment call. Both sentences belong to Anthropic's "Payments, account numbers, and financial records" block.